Cut-off output is best thrown away and requested again with more room, up to a limit you choose. In TypeScript, the tool runner of the Claude SDK (beta) supports this inside its `for await` loop. Detect truncation with `message.stop_reason === "max_tokens"`, give up once the budget hits a ceiling such as 8192, and otherwise double it without exceeding that ceiling. The partial message stays out of the history because the new budget is applied with `runner.setMessagesParams()`.

```typescript
const MAX_TOKEN_CEILING = 8192;

for await (const message of runner) {
  if (message.stop_reason !== "max_tokens") continue;
  const current = runner.params.max_tokens;
  if (current >= MAX_TOKEN_CEILING) break;
  const doubled = Math.min(current * 2, MAX_TOKEN_CEILING);
  runner.setMessagesParams((params) => ({ ...params, max_tokens: doubled }));
}
```